**Which enrollments List Academy Enrollments includes**

List Academy Enrollments (`GET /v1/organizations/academy/enrollments` in the Claude API) limits its results in two ways. The enrollment must belong to a current member, and it must count toward the organization. An enrollment, meaning one member's progress in one Claude Academy course, usually counts toward whichever organization the member was signed in to at the time of enrolling. The endpoint is for Claude Enterprise organizations without HIPAA readiness enabled and takes an Admin API key with the `read:academy` scope.